**`CLAUDE_CODE_PLUGIN_GIT_TIMEOUT_MS` and npm plugin installs in Claude Code 2.1.51**

`CLAUDE_CODE_PLUGIN_GIT_TIMEOUT_MS` configures the git timeout for the Claude Code plugin marketplace. It was added in version 2.1.51 (February 24, 2026), the release that raised the default timeout from 30s to 120s. Plugin installation from npm sources changed in that version as well: Claude Code gained support for custom npm registries and for pinning a specific version of a plugin.